Kenji sells home espresso gear and is planning his first Reddit campaign. He has a long list of coffee communities, hobby topics and search terms, and he cannot tell which of them are worth testing.

The reddit-ads-community-targeting skill is meant for this stage. It ships in Reddit Ads Optimizer – Automations.app, a plugin in the Claude marketplace with nine read-only skills for Reddit Ads. According to the listing, the skill maps Reddit communities, interests and keywords to hypotheses. Kenji's three lists match those three inputs, and the result is a set of hypotheses about them.

The listing also states two limits on how the skill works. It does the mapping without scraping, and it does so without inferring personal traits. If Kenji hoped to harvest data from Reddit or to guess at the characteristics of individual users, this skill is described as doing neither.